**Q: If I enable debug logs in the Anthropic TypeScript SDK, will my API key get printed? Does the SDK scrub everything sensitive?**

It scrubs some things, not everything. The SDK redacts some authentication-related headers in its logs, such as `authorization` and `x-api-key`, so the values of those two headers are hidden.

Bodies are a different matter. At the `'debug'` level, the SDK logs HTTP requests and responses, including headers and most bodies, and sensitive data in those request and response bodies might still be visible. Text that you put in a prompt, or that comes back in a response, could therefore end up in the log output. Header redaction doesn't mean the whole log has been cleaned. The default level is `'warn'`, which shows only warnings and errors.